"The stack", "the MCP tunnel stack", "the tunnel deployment" and "your deployment" are four aliases for one thing in MCP tunnels on Claude Platform (research preview): the tunnel stack. It consists of two containers that you run inside your network, namely the proxy (Anthropic's routing component) and cloudflared (Cloudflare's tunnel connector). A single stack serves a single tunnel. When you need availability, you replicate the stack across hosts.